The SDK tool runner (beta) for the Claude API is the subject of two misconceptions that push developers toward a manual loop. One says it requires Zod or Pydantic. In fact `betaTool()` in TypeScript and `@beta_tool` in Python accept raw JSON Schema, and other SDKs use plain structs, maps or classes. The other says the final turn is hard to detect. Iteration ends when Claude stops calling tools, and the last yielded message is the final response.